**What window a bare alias or non-1M model gets in Claude Desktop on 3P**

Consider a gateway routing alias that Claude Desktop on third-party (3P) doesn't recognize, listed in `inferenceModels` with neither `supports1m` nor `behavesAs`. Or consider `us.anthropic.claude-opus-4-6-v1`, which has no native 1M context window, listed without `supports1m`. Chats, tasks, and Code sessions on either entry assume a context window of 200K tokens. Where the deployment takes 1M-token requests for that model, a larger context window can be configured for it.